**Arguments of `anthropic_beta_memory`**

The `anthropic_beta_memory` data source of the Anthropic Terraform provider reads a memory, a text document inside a memory store. It requires exactly one argument, `memory_store_id`, a String holding the ID of the store that contains the memory, in the form `memstore_...`. Four further arguments are optional: `memory_id`, `find_one_by`, `view` and `betas`.

```hcl
data "anthropic_beta_memory" "example" {
  memory_store_id = "memstore_..." # required
  memory_id       = "mem_..."      # optional
}
```